# One-page CMEK briefing for a manager who oversees several Claude products

**The mechanism.** Anthropic encrypts stored data with data keys. Under customer-managed encryption keys (CMEK), your company's key encrypts, or wraps, those data keys, an arrangement called envelope encryption. Your key sits in your key management service (KMS), and Anthropic asks that service to wrap or unwrap a data key in order to write or read data.

**How far one key reaches.** The answer changes with the product:

| Product | What a key protects | Key count |
|---|---|---|
| Claude Platform | A workspace | One key can serve several workspaces |
| Claude Platform on AWS | A workspace | One key can serve several workspaces |
| Claude Models on Google Cloud (Anthropic managed) | A workspace | One key can serve several workspaces |
| Claude Enterprise | The whole organization | Only one key per organization |

The product also determines which data the key protects, so a coverage answer for one product should not be assumed for another.

**Where to send common questions**

- "Was our CMEK configuration changed?" Check the Compliance API Activity Feed, where configuration changes appear.
- "When did Anthropic use our key?" The Activity Feed does not show key operations. Your cloud's audit log can record them.
- "Which cryptographic standards apply, FIPS for example?" Read the CMEK whitepaper in Anthropic's Trust Center, https://trust.anthropic.com/resources.